**Q: Comparing raw tool-loop responses, Claude Opus 5 has `text` blocks between its tool calls and Claude Fable 5.2 doesn't. Did the model stop narrating?**

The narration moved to a different block type. Claude Opus 5 returns what it writes between tool calls as `text` blocks. Claude Fable 5.2 delivers it as progress-update `thinking` blocks, with at most one ahead of each tool call.

If your interface displays that narration, make two changes. First, set `thinking.display`, using either `"updates"` (in beta) or `"summarized"`. Second, have the renderer look at the `thinking` blocks that sit between `tool_use` blocks and show the ones that aren't empty. A renderer that only looks for `text` blocks won't pick up these updates on Claude Fable 5.2.